**A string check for interface copy**

Dozens of contributors edit the interface text of an HR onboarding platform, and someone keeps renaming its paperwork helper in pull requests. The lead developer wants an automated check that catches labels the company may not ship.

The helper is built on Claude Managed Agents (beta). Its branding guidelines put four names off limits for partners that reference Claude, and a short Python check can hold them:

```python
NOT_ALLOWED = [
    "Claude Code",
    "Claude Code Agent",
    "Claude Cowork",
    "Claude Cowork Agent",
]

def violations(label):
    return [name for name in NOT_ALLOWED if name in label]
```

Allowed replacements are "Claude Agent" (preferred for dropdown menus), "Claude" within a menu already labeled "Agents", and "{YourAgentName} Powered by Claude" for an existing agent name. A text check cannot see images, so a person still needs to watch for Claude Code-branded ASCII art or visuals that mimic Claude Code, which are also not allowed.